**Estimating the work: infrastructure and people**

Asked to scope a move, the tech lead of a construction bidding tool wrote a single line: "create cloud bucket." The tool uses Claude Fable 5.2, and the company wants its safety data held in its own cloud account.

Enterprise Frontier Safeguards (EFS), a beta Zero Data Retention arrangement for eligible organizations, has two parts, so the estimate needs a second line.

The first is customer-owned storage, a bucket that receives Sealed Safety Data: prompts, responses, and model reasoning, encrypted in Anthropic's format and unreadable by your team. Your cloud provider bills for it as usual.

The second is reviewing Safety Cases, the flagged cases from automated safety monitoring. Anthropic Human Review is always off under EFS, so the company's staff receive, investigate, and respond to what Anthropic sends. Never send protected health information (PHI) to an EFS workspace.